Gather four things before registering an Apple app to call Claude without a key: a name, your Apple Developer Team ID, between 1 and 32 bundle IDs, and the workspace that will pay for usage. Choose that workspace carefully, because the choice is permanent and a workspace with Anthropic Human Review switched off is incompatible with App Attest. A Claude Console organization admin then enters these details at `platform.claude.com/keys/app-integrations` by clicking **Create app integration**, which enables App Attest for the beta Claude for Foundation Models Swift package.